A backend engineer sees the Claude API return an error code that his installed copy of the Anthropic TypeScript SDK has no class for. He opens the anthropic-sdk-typescript repository planning to write that class by hand and send a pull request.

The repository's CLAUDE.md tells him not to. Generated code maps each response to an error by its HTTP status and, where the spec declares error codes, by its code. When the SDK version in use doesn't know a code, the response gets the error for its status, so his application still receives a status error. Contributors leave this mapping to the generated code. The error for a status or a code is generated from the spec, which means nobody hand-writes one, and a new one is a change to the spec.